A small team is building an assistant that drafts grant applications for nonprofits. They are about to send their first requests to Claude Fable 5.2 and want to know how hard the model should work by default.

The relevant setting is effort, which controls how much Claude Fable 5.2 thinks, how many tool calls it makes, how long a turn takes, and how many tokens it uses. On the Claude API, the default for Claude Fable 5.2 is `high`, and that is the recommended place to begin.

From there, the use case decides. The team assembles its own evals, such as sample grant briefs with a scoring rubric, and records results at `high`. They then try moving effort down or up and compare. If draft quality holds at `medium`, they move down to it. The final choice rests on their own test results.